A cloud engineer is writing the policy for an AWS KMS key that will encrypt one Anthropic Workspace's data. He wants the key scoped to that Workspace and is looking for the value to put in the policy's condition.

The value is `compartment_id`, the identifier of the Workspace's encryption compartment. The `anthropic_beta_workspaces` data source in the Anthropic Terraform provider (public beta) returns it for every Workspace in `items`:

```hcl
data "anthropic_beta_workspaces" "target" {
  ids = [var.workspace_id]
}

output "compartment" {
  value = data.anthropic_beta_workspaces.target.items[0].compartment_id
}
```

For an AWS KMS customer-managed encryption key (CMEK) that isn't bound to a user profile, he references this value in the KMS key-policy condition, which scopes the key to that compartment. A colleague whose keys are on GCP or Azure can skip this step. On those clouds Anthropic enforces the compartment binding automatically, and the key configuration does not need to reference the value.